The infrastructure README of anthropics/riv2025-long-horizon-coding-agent-demo, an archived demo repository, gives a short sequence for deploying its AWS CDK stack. The prerequisites install dependencies, configure AWS credentials and bootstrap CDK, the last of which is needed the first time only. Changes are then previewed and deployed, with optional custom configuration passed through `-c`.

```bash
npm install
aws configure
cdk bootstrap   # first time only
cdk diff
cdk deploy
cdk deploy -c projectName=my-agent -c environment=prod
```